**We maintain one service in C# and another in Rust, and both need to reach Claude Platform on AWS. What does setup look like in each?**

Each language has one install command and one constructor for Claude Platform on AWS, the Anthropic-operated access to Claude through AWS infrastructure.

For C#, add the `Anthropic.Aws` package:

```bash
dotnet add package Anthropic.Aws
```

```csharp
new AnthropicAwsClient()
```

For Rust, add the `anthropic` crate with its `aws` feature enabled:

```bash
cargo add anthropic --features aws
```

```rust
anthropic::platforms::aws::Client::from_env()?
```

So C# uses a dedicated package, and Rust uses a feature flag on the crate. Both services need an AWS region and a Claude workspace ID, and neither value has a default. Set `AWS_REGION` and `ANTHROPIC_AWS_WORKSPACE_ID` in each environment, and send bare model IDs such as `claude-opus-5-6`.